**Running an agent every night without a person watching**

Suppose an agent should tidy a reporting folder at 2 a.m., using the Claude Managed Agents beta on Amazon Bedrock. Four steps cover the differences that matter for unattended runs.

1. **Start the session from Amazon EventBridge Scheduler.** Scheduled deployments aren't available on Amazon Bedrock, and EventBridge Scheduler is the replacement.

2. **Don't plan around a webhook.** Webhook notifications are missing on Amazon Bedrock. So are credential vaults, Dreams, dynamic workflows, fast mode, GitHub repository resources and session outcomes, so remove any of these from the job's design.

3. **Know what an unset permission policy does.** A permission policy controls whether a tool call needs approval. If `default_config` has no policy, the agent toolset (the built-in tools) and MCP toolsets receive `auto`. Each call then has three possible results: it runs without approval, it waits for approval, or it is denied. Where `auto` isn't available, the default is `always_ask`, and every call waits.

4. **Keep a client ready to answer.** A waiting call holds up the session, and no time limit ends the wait. The session stays that way until your client responds to the confirmation request or interrupts the session. If several confirmations are pending, send each in its own request. On AgentCore Runtime, a wait that lasts long enough can outlive the session's container and the files inside it, which for this job could mean losing the night's work before anyone arrives.

Session budgets are also unavailable on Amazon Bedrock. To watch what each nightly run consumes, have your application track the session's `usage` field (`Usage` in C# and Go).